# How to write the smallest valid MCPB manifest

An MCPB bundle ships a local stdio MCP server with its runtime. These steps produce a manifest that satisfies schema v0.4, as documented by the `build-mcpb` skill in the `mcp-server-dev` plugin.

1. Point `"$schema"` at the published schema so that your editor validates as you type. The schema declares `additionalProperties: false`, so an unknown key is rejected.
2. Fill in the five required descriptive fields: `manifest_version` as `"0.4"`, a unique lowercase, hyphenated `name`, your package's semver `version`, a one-line `description` for the marketplace, and an `author` object in which `email` and `url` are optional.
3. Add the sixth required field, `server`. Choose a `type` of `"node"`, `"python"` or `"binary"`. Give `entry_point` the relative path of the main file; this value is informational only.
4. Describe the launch in `mcp_config`: `command` names the executable, `args` is the argv array, and `env` lists environment variables if the server needs any.

```json
{
  "$schema": "https://raw.githubusercontent.com/anthropics/mcpb/main/schemas/mcpb-manifest-v0.4.schema.json",
  "manifest_version": "0.4",
  "name": "hello",
  "version": "0.1.0",
  "description": "Minimal MCPB server.",
  "author": { "name": "Your Name" },
  "server": {
    "type": "node",
    "entry_point": "server/index.js",
    "mcp_config": {
      "command": "node",
      "args": ["${__dirname}/server/index.js"]
    }
  }
}
```

Here `${__dirname}` expands to the absolute path of the unpacked bundle directory.

Two field names are absent from v0.4. There is no `entry` field, because the entry point is `entry_point` nested inside `server`. There is also no `minHostVersion`; a minimum host version is declared as `compatibility.claude_desktop` in the optional `compatibility` block.